**Q: Years of tuning went into our voyage-3-large setup. Is that still Voyage AI's top retrieval model, and would a newer one change my limits?**

`voyage-3-large` now belongs to the previous generation. Its successor, `voyage-4-large`, offers Voyage AI's best general-purpose and multilingual retrieval quality.

The published limits match. Each model has a context length of 32,000 tokens, and each outputs 1024-dimension vectors by default, with 256, 512, and 2048 available as alternatives. In the `voyageai` Python package, a call to the newer model looks like this:

```python
import voyageai

vo = voyageai.Client()
texts = ["Sample text 1", "Sample text 2"]
result = vo.embed(texts, model="voyage-4-large", input_type="document")
```

MongoDB's documentation has a model lifecycle page that gives the status and recommended replacement for `voyage-3-large`.